**Q: So the Zoom `VirtualMic` send loop just sleeps a flat 20 ms after every audio chunk?**

Not a flat 20 ms. The `VirtualMic` example for the Windows Video SDK, in the Zoom plugin of Anthropic's knowledge-work-plugins repository, subtracts the time already spent on the chunk. It records `std::chrono::steady_clock::now()` at the start of each iteration, does the reading and sending, then sleeps for 20 ms minus the elapsed time:

```cpp
auto chunkInterval = std::chrono::milliseconds(20);

auto startTime = std::chrono::steady_clock::now();
// ... send chunk ...
auto elapsed = std::chrono::steady_clock::now() - startTime;
auto sleepTime = chunkInterval - elapsed;
if (sleepTime.count() > 0) {
    std::this_thread::sleep_for(sleepTime);
}
```

The sleep happens only when the remainder is positive, so an iteration that already took 20 ms or more moves straight on to the next chunk. This is how the loop keeps its audio timing steady.